**Q: My MCP weather tool already returns text. Why does the Python example send the data a second time as JSON?**

The two forms serve different readers. In the Python weather server tutorial for the Model Context Protocol (MCP, docs version 2026-07-28), the tools `get_alerts` and `get_forecast` each return their result twice. `content` carries text meant for the language model to read, such as formatted lines like "Temperature: 72°F". `structured_content` carries the same data as JSON that conforms to the tool's output schema, which is the declared shape of data that clients should expect. Applications can use that JSON directly. The tutorial requires Python 3.11 or higher and the Python MCP SDK 2.4.0 or higher.